The head of internal training at a mid-sized firm is preparing a slide on how quickly staff at other companies took up AI tools. He needs real figures with their time frames.

Vanta's Claude case study supplies two. Internal developer adoption of AI tools at Vanta, a cybersecurity company with a trust management platform, grew by 113% in 2 months. Its team Slack channel for AI experimentation grew from 30 to more than 130. The case study credits Vanta's success with Claude for driving this internal adoption. Iccha Sethi, VP of Engineering at Vanta, said the team had been skeptical of code generation tools after trying alternatives, and that the high-quality code from Claude 3.7 Sonnet built trust in AI coding tools among its engineers.